`ANTHROPIC_API_KEY` is the environment variable that the Anthropic SDKs read automatically to authenticate with the Claude API. When it isn't set, the SDKs use the credentials from signing in with `ant auth login`, a command of the `ant` CLI. The quickstart programs for Java, PHP, Ruby and Rust accordingly construct their clients with no key in the code.

```java
var client = AnthropicOkHttpClient.fromEnv();
```

```php
$client = new Client();
```

```ruby
client = Anthropic::Client.new
```

```rust
let client = Client::from_env()?;
```